An extra item on a closing checklist gets removed during review, while a missing one may not be recoverable. That asymmetry, phrased as under-handoff being "a one-way door" and over-handoff being "corrected in review," decides how ambiguous findings are treated. If it is unclear whether a finding is a pre-closing action or a post-closing covenant, it goes to `closing-checklist` flagged, and the purchase agreement settles whether it stays. The rule comes from `diligence-issue-extraction` in Anthropic's claude-for-legal corporate-legal plugin.